Anyone who would rather launch the API and the two web apps separately than use `scripts/run_demo.py` has a manual route for the ACME Travel demo in Anthropic's anthropics/commerce-agents repository. It depends on having run `npm ci` inside `examples/` beforehand. The API command is:

```bash
uvicorn travel.api.main:app --app-dir examples --reload --port 8001
```

After that, `npm run dev` in `examples/travel/storefront-web` serves port 3001, and the same command in `examples/travel/merchant-web` serves port 3101.